Months ago, Gareth let Claude study his old emails so that its drafts would sound like him. His tone has changed since he moved into management, and he keeps restarting Outlook and opening fresh chats in the hope that Claude will take another look.

It will not. Claude for Outlook reads sent mail to build the writing style guide only when the user has just agreed to it, once for each agreement, and it stores no standing agreement. Loading the add-in, a new chat, a change of user, a timer, and an earlier failed attempt never start the read.

Gareth has to agree again, using "Learn my writing style" under Writing style in Settings, where that button is available. To build the guide, the add-in then sends recent sent mail, with the first recipient's address of each message, to the model endpoint.